**Blocked pings and faulty ping/pong code in RTMS bots**

A firewall or proxy that blocks WebSocket pings is one thing to rule out when a bot for Zoom Real-Time Media Streams (RTMS) loses its connection. The bot's own ping/pong implementation deserves a review for correctness too. The RTMS Bot guide of the partner-built Zoom plugin, published in Anthropic's knowledge-work-plugins repository, gives these as the third and fourth steps (ping/pong first, then firewall or proxy) for a connection that closes with the error "Keep-alive timeout".